First the continuation is dropped, and only afterward the token. An application recovering from a Claude refusal begins by sending another model the original messages, the partial response to continue, and the credit token from the refusal. A 400 error leads to the same messages without the partial response but still with the token. Another 400 leads to a plain resend that has neither, unless server tools already ran, in which case that last resend is skipped. This sequence is the recovery order for fallback credit, a Claude API beta enabled by `fallback-credit-2026-07-01`.